# How to write a custom output style for Claude Code

A custom output style sets how Claude responds throughout a Claude Code session using instructions that you write. It is a Markdown file with metadata in frontmatter at the top and the instructions below.

**Step 1: choose a location.** There are three levels:

- User: `~/.claude/output-styles`
- Project: `.claude/output-styles`
- Managed policy: `.claude/output-styles` inside the managed settings directory

A plugin can also ship styles in an `output-styles/` directory.

**Step 2: name the style.** The style takes its name from the file name unless the frontmatter sets `name`. In the VS Code extension, the **Output styles** menu can create the file for you, which requires Claude Code v2.1.261 or later.

**Step 3: decide about the coding instructions.** Add `keep-coding-instructions: true` when you are changing how Claude communicates but want it to code the same way. Omit the field when Claude won't be doing software engineering.

**Step 4: write the file.** This style opens explanations with a diagram and keeps the coding behavior:

```markdown
---
name: Diagrams first
description: Lead every explanation with a diagram
keep-coding-instructions: true
---

When explaining code, architecture, or data flow, start with a Mermaid diagram showing the structure, then explain in prose.

## Diagram conventions

Use `flowchart TD` for control flow and `sequenceDiagram` for request paths. Keep diagrams under 15 nodes.
```

**Step 5: turn it on.** In the terminal, run `/output-style <style>`, or run `/config` and select your style under **Output style**. The terminal reads style files when Claude Code starts, so restart it if you created or edited the file while a session was running.